The output format in Anthropic's example ticket routing prompt has two parts that Claude writes in a set order. A one-sentence summary of the customer's request comes first, inside `<summary>` tags. The intent label, the category assigned to the ticket, follows inside `<intent>` tags. The prompt ends with this reminder:

```text
Remember to always include your one-sentence summary before your intent output. The summary should be enclosed in <summary> tags and the intent in <intent> tags. Return only the summary and the intent.
```